"Unfortunately the essay does not provide a definitive answer about the most fun thing to do in San Francisco." Variants of this reply came from Claude 2.1 when it was asked about a sentence planted in a long document of essays. The model often said that the text gave too little context to answer, although the planted sentence was there to be retrieved. This behavior appeared in the needle-in-a-haystack evaluation that Gregory Kamradt conducted in November 2023.